Before handing his team a new way to sort webinar sign-ups, a sales manager wants to know what happens between pasting the names and seeing records saved.

List Mode, the part of the Common Room plugin's prospect skill that qualifies a list a seller supplies, has Claude work through six steps in order:

1. Read the list and find one identifier per row.
2. Split records already known in Common Room from new ones.
3. Look up the new ones in Prospector, Common Room's source for companies and contacts not yet in the workspace.
4. Score each row's fit.
5. Present the results, Strong fits first.
6. Save the rows the seller approved.

Saving comes last, after the seller has seen the scored table, and the skill saves or segments nothing without the seller's approval.